**Q: Where's the refund button for a paid Claude plan?**

The request goes through the support messenger in your Claude account, and it applies to payments that Anthropic's Terms of Service define as refundable.

1. After logging in, click your name or initials in the lower left corner.
2. Pick "Get help." A messenger opens on the right side of the window.
3. Click "Send us a message."
4. Click "Accept," then choose "Claude Refund Request."
5. Select your refund reason.
6. Follow the prompts, which check your eligibility.
7. If you qualify, stay in the messenger to cancel the plan and refund it.

Subscriptions paid for on Claude for iOS are different, because only Apple can refund App Store charges.